**Q: Our naming convention is dotted, like `acme.inventory.v2`. Fine to reuse for server names in Claude's MCP connector?**

Change it first. In the MCP connector (beta, Messages API), server names should be short and contain only ASCII letters, digits, hyphens and underscores. A dot is outside that set, and names that break the rule can return a 400 on Claude Opus 5.6 and Claude Sonnet 5.6. Spaces and accented letters fall outside it too.

`inventory-v2`, `acme_inventory` and `example-mcp` all fit. The name appears in two places, and both have to match: the `name` in `mcp_servers` and the `mcp_server_name` in the `mcp_toolset` entry. In Python:

```python
mcp_servers=[{"type": "url", "url": "https://example/sse", "name": "inventory-v2"}],
tools=[{"type": "mcp_toolset", "mcp_server_name": "inventory-v2"}],
```